**Reading through `RGBToYUV420` in the Zoom plugin's Send Raw Video example, it looks like U and V get skipped on most pixels. That's deliberate, right?**

It is. The function, from the Windows Video SDK skill of the partner-built Zoom plugin (anthropics/knowledge-work-plugins), writes Y, the brightness value, for every pixel. It computes the color values U and V at quarter resolution, only where both x and y are even, and stores them at index `(y / 2) * (width / 2) + (x / 2)`:

```cpp
yBuffer[y * width + x] = (char)Y;

// U and V at quarter resolution
if (y % 2 == 0 && x % 2 == 0) {
    int uvIndex = (y / 2) * (width / 2) + (x / 2);
```

This matches YUV420 (I420), whose U and V planes are each a quarter of the Y plane's size.